**Q: New to Claude Code here. Is there a way to get Claude to run my checks before it commits, without my asking every time?**

Give one of your skills the name `verify`. Claude Code 2.1.286 (September 30, 2026) improved its commit guidance so that, when your project skills or user skills include one named `verify`, Claude was told to run it right before committing.

There are two exceptions: docs-only commits and tests-only commits, where Claude isn't told to run the skill. The name is what triggers the guidance, so use exactly `verify`. Either location works, whether the skill belongs to the project or to you as a user. If you want the checks run on a docs-only or tests-only commit as well, ask Claude for that yourself.